The README of the fakechat plugin for Claude Code has a heading "Not a real channel" and says: "This is a dev tool, not a messaging bridge." It lists what the plugin lacks, namely history, search, an access.json file and a skill. The browser UI works in a single tab and starts fresh on every reload.